**If tool search isn't metered, is it invisible in my usage numbers?**

*Someone told me the Claude API's tool search tool is unmetered, so I left it out of our token forecast.*

Put it back in, under input tokens. The accurate statement is that tool search isn't metered as a separate server tool, which is why the response's `usage.server_tool_use` object has no field for it. The definitions that a search brings into context are another matter: they count as input tokens, exactly like any tool definition you load up front. If Claude searches your deferred catalog and discovers four tools, those four definitions are counted as input. For forecasting, estimate the size of the definitions that searches will load, and read the effect from input tokens instead of looking for a search counter.